When you are trying out Claude API calls at your desk and want them to run under your own identity, the method to choose is signing in with the `ant` CLI. Access is limited to one workspace, and the caller that the API sees is you. Code in CI, on a server or inside an iOS or macOS app has other methods; CLI sign-in is the one for your own computer.